Something keeps disappearing inside a bike-share company's Go gateway. Requests bound for the Claude API arrive as JSON, get decoded into a struct for logging, and are encoded again before sending. The forwarded body differs from the incoming one, yet every `err` is nil. The engineer wants to know what to look for in the diff.

When JSON passes through an Anthropic Go SDK parameter struct (a request type with `Param` in its name, such as `MessageNewParams`), three kinds of data can be lost silently:

1. Keys that the struct doesn't define.
2. Variants that the SDK doesn't know, for most unions.
3. Explicit `null` values on fields that aren't `param.Opt[T]`, the type of most optional primitives.

After `UnmarshalJSON`, calling `param.SetJSON` (SDK v1.20.0 or later) attaches the raw JSON, which a `MessageNewParams` then sends in place of its body fields. For a value that is itself a union, omit the `UnmarshalJSON` call.